To return relevant map and weather results in Claude, the provider is given the user's IP address, and consent decides whether location data goes along with it. A user on a Claude Team or Enterprise plan who has not consented shares no location data, although the IP address is still sent. The recipient is Google, because these results come from Google Maps.